After setting or clearing a workspace's rate-limit overrides on the Claude API, the caller gets back the targeted group's entry as it looks with that request applied. The entry comes in the same shape as what `GET /v1/organizations/workspaces/{workspace_id}/rate_limits` returns. This return value of Set Workspace Rate Limits, the POST endpoint at `/v1/organizations/workspaces/{workspace_id}/rate_limits/{rate_limit_id}`, is a `WorkspaceRateLimit` object.